The maker of a moving-company quote bot wants replies from the Claude API to arrive sooner, and she expects to see a price for testing before anything else. When she runs `/claude-api latency-optimize`, the order is different. The findings come first, then one `AskUserQuestion` call with multiple-choice questions about her restrictions: whether cost per task can rise, how much quality can drop, which latency metric matters, and which requests count. Only after she answers does the request to approve billed measurement appear, priced on those answers, and that request ends the turn.

The order has a mechanical reason. An approval request printed ahead of the `AskUserQuestion` call never gets a reply. Until she says yes to the priced request, nothing billed runs.